A neuroscientist has finished training a model that corrects batch effects in his brain cell samples. He wants clusters and a picture for lab meeting that shows how the batches sit relative to those clusters.

The scvi-tools reference `scrna_integration.md` in Anthropic's bio-research plugin shows what follows scVI training, with `model` as the trained scVI model and `sc` as scanpy:

```python
adata.obsm["X_scVI"] = model.get_latent_representation()

sc.pp.neighbors(adata, use_rep="X_scVI", n_neighbors=15)
sc.tl.umap(adata)
sc.tl.leiden(adata, resolution=1.0)

sc.pl.umap(adata, color=["batch", "leiden"], ncols=2)
```

The latent representation is the shared space where batch effects are removed, and it is stored as `X_scVI`. Passing `use_rep="X_scVI"` builds the neighbors, 15 of them, on that integrated space. UMAP and Leiden clustering at resolution 1.0 come next. The final plot has two columns, one colored by batch and one by Leiden cluster.